The creator of a Spanish flashcard app wants an assistant that turns word lists into study decks, and she expects to describe it and run it in one request. Claude Managed Agents splits that into two steps.

First comes the agent: a reusable, versioned object holding `name`, `model`, `system` and `tools`. Second comes the session, a running instance of that agent inside an environment (the template for the container where tools execute). A session is meaningless without a pre-created agent, which it references by ID. In the TypeScript SDK:

```ts
const agent = await client.beta.agents.create({
  name: "Deck Builder",
  model: "claude-opus-5-6",
  system: "You turn word lists into flashcard decks.",
  tools: [
    {
      type: "agent_toolset_20260401",
      default_config: { permission_policy: { type: "auto" } },
    },
  ],
});

const session = await client.beta.sessions.create({
  agent: agent.id,
  environment_id: environmentId,
});
```

Later decks reuse `agent.id` and repeat only the second call.